**Why does my drift analysis from the Claude for Financial Advisors plugin have no rebalance plan in it?**

The most likely reason is that the run was an analysis-only pass. The drift-analysis template in Anthropic's Claude for Financial Advisors plugin, `skills/portfolio-rebalance-review/templates/drift-analysis.md`, includes the "Draft Rebalance Plan" and "Before / After" sections only on a full rebalance prep. On an analysis-only pass, both sections are left out of the document entirely. The Scope field in the document header shows which kind of run it was: it reads either "analysis only, per advisor request" or "full rebalance prep — the draft rebalance plan, model mapping and rationale memo follow below".